`<WORKSPACE_ID>` is the last placeholder in a full workspace ARN on Claude Platform on AWS, the form you can list in a KMS key policy for customer-managed encryption keys (CMEK):

```text
arn:aws:aws-external-anthropic:<REGION>:<AWS_ACCOUNT_ID>:workspace/<WORKSPACE_ID>
```

It takes the workspace ID, which begins with `wrkspc_`. The compartment ID is a different value and doesn't belong in this position.